**A usable reply with nothing saved behind it**

Your application can show or act on a reply that a fallback model wrote, because it arrives like any other Messages API response. What is missing is the server-side copy: the API leaves that turn out of the stored conversation, and you can't build the next turn on its `id`. The reason is the single-model rule of message threads, a beta feature of the Claude API (`message-threads-2026-08-12`). Each thread stays with one model, and that rule limits how server-side fallback works on it.